Recovery from a broken desktop sequence happens on the model's following turn. Say `claude-opus-5-6`, using the computer use toolset `computer_toolset_20260801` on the Claude API, requested a click, some typing and a screenshot in one response, and the click failed. It learns that the click went wrong and that the other two actions were skipped, and then it makes a new plan. All of that information reaches it through the `tool_result` blocks the application sends back.